The Wingify plugin for Claude lists 15 tools with the `fe_` prefix in the Claude marketplace. Thirteen are named for feature flags or feature flag rules, and the other two are `fe_get_fme_metrics_tool` and `fe_list_projects_and_environments_tool`. As their names indicate, the first gets the metrics that the tool name labels `fme`, and the second lists projects and environments.